**What exactly goes back into `messages` after each response in an async tool loop? Just the `tool_use` blocks I'm answering?**

Store the response's entire `content`. On the Claude Messages API, a response can include thinking blocks alongside `text` and `tool_use` blocks, and a filter by block type would drop them from the conversation.

This applies to any loop that uses async tools, where your application answers a slow call with a `running` result and sends the outcome in a later request. The sample Python loop based on the tutorial "Build an async tool loop" already stores the whole `content`, even though it leaves out the `thinking` parameter. Keep that behavior if you add `thinking` or port the loop to another language.